**Mods waiting to load in a cloud session**

In a Claude Code cloud session, mods you installed can be in a waiting state that sending one more message addresses. The refusal text for this state begins `hooks modules a person installed wait for the rollout switch in this process`. Read the whole line before acting. When it contains `could not be read`, or when Claude Code shows `Mods you installed aren't running in this session`, the right move is a new session, not another message.